The developer of a recipe planning app has been pasting sample arguments into a long prompt to demonstrate how her meal scheduling tool should be called. The Claude API has a dedicated place for those samples: `input_examples`, an optional tool definition property that provides example input objects showing Claude how to call the tool. She moves the samples onto the scheduling tool's entry in the `tools` array.

The property works on user-defined tools like hers and on Anthropic-schema client tools, where Anthropic defines the schema and the application executes calls, such as the bash, text editor and memory tools. Three client tools are excluded: `computer_toolset_20260801`, `browser_toolset_20260801`, and the wait tool (`wait_20261101`). Server tools, which run on Anthropic's infrastructure, don't support it either, so she can't attach examples to web search, web fetch or code execution.